An engineering lead reviewing an agent design notices two camps on her team: one wants every sales prediction handed to a helper agent, the other wants none of them handed off. The `forecasting` skill in StockPilot, the inventory-agent workshop (W5) from Code with Claude 2026, takes neither side. It defines two paths. Path A has the agent compute the forecast itself through code execution. Path B has it spawn a forecaster subagent, a separate agent with its own context window. The skill asks the agent to pick between them per task and gives the cost of each mistake: "using a subagent when you don't need one wastes turns; skipping it when you do gives you a bad number." Short, ordinary cases go to Path A, while long horizons, seasonal products, promos and trend breaks go to Path B.